**`session_thread_id` on `agent.mcp_elicitation` (Managed Agents on Amazon Bedrock, beta)**

`session_thread_id` holds the id of the child thread whose tool call triggered an elicitation, meaning an MCP server's request for a person to act. It has a value only on the copy of the event in the primary thread's stream. On the child thread's own stream it is null, and it is also null when the primary thread made the call. The two copies of a child thread's event share one `id`, so send a single answer.